An 800-line `UserService` class can be broken apart without you watching, provided the target structure is defined first. Name the pieces: `UserAuthService` for login, logout, and sessions, `UserProfileService` for profile CRUD operations, and `UserPreferencesService` for settings and preferences. End the prompt by requiring that every test keeps passing, so Claude can confirm nothing broke. Such clearly scoped refactoring, which also includes extracting code and organizing modules, takes time but rarely needs guidance midway, and that makes it a good job for a cloud session in Claude Code, which runs on cloud infrastructure.